**How Resumable Messages turns are billed**

Resumable Messages is a beta feature of the Claude API, used with the beta header `resumption-2026-10-08`. One turn of a conversation can span several requests: a response pauses, and a *resuming request* continues it. Billing follows the requests. The API charges for each request of the turn that it serves, and retries are charged as well.

Two counters in `usage` explain most of the bill: `output_tokens` and `input_tokens`.

On the output side, the same text never counts toward `output_tokens` twice. Text generated before a pause is not charged as output again when the turn continues. One case adds output cost: when a model's text is refused and another model starts that text again, both models produced output, and you pay for the output of both.

The input side is where resuming adds to the total. A resuming request shows the model the output that it produced earlier in the turn, and that earlier output is billed as input. The incomplete block, which is the content block left unfinished at the pause, counts toward `input_tokens`.

As a result, a token can be billed once as output when it is generated, and then as input when a resuming request shows it to the model. An estimate that counts only the final text and the original prompt misses the earlier output billed as input, and it also misses any retries that the API served.